**Anthropic hosts the Access Transparency log, so why would I store checkpoints on my side at all?**

Your own record of what the log said on a particular day is the strongest evidence available to you. A checkpoint is a short signed statement that commits to every entry so far in the transparency log, which is in beta. Write one out with `axt-verify --save FILE` and archive it, daily for example, in storage you control. Months afterward, pass it back with `--from FILE`, or with `--from-trusted` if its signing key has rotated out. A consistency proof, which shows that the log only appended entries, must lead from the archived checkpoint's tree size to whichever checkpoint the log serves then. If it does not, verification fails.